# Design note: guiding Claude Code's contributions in GitLab

**Scope.** A team is adopting Claude Code for GitLab CI/CD, which is in beta and maintained by GitLab. Claude runs in pipeline jobs and proposes changes as merge requests (MRs). This note records how the team steers and checks that work.

**Conventions live in `CLAUDE.md`.** The team keeps a file of that name at the root of the repository. It holds coding standards, review criteria and rules particular to the project. Claude reads it during each run and follows its conventions in the changes it proposes, so those rules don't need repeating in every `@claude` comment.

**The file stays short.** A focused, concise `CLAUDE.md` is one of three ways to improve performance. The second is writing issue and MR descriptions clearly, which cuts the number of iterations needed to reach the right change. The third is caching npm and package installs on the runners wherever that is possible.

An illustrative file:

```markdown
# Coding standards
- Match the structure of neighbouring modules.

# Review criteria
- A bug fix includes a test.

# Project rules
- Don't edit generated files.
```

**Guidance doesn't replace controls.** `CLAUDE.md` shapes what Claude writes, and the pipeline is secured separately. The Claude job receives limited permissions, and its outbound network access is restricted as well. An MR that Claude opens goes through review exactly as a teammate's would.